**When is the "feature lockdown" IAM policy the right pick on Claude Platform on AWS, as opposed to cutting off the workspace entirely?**

Reach for it when a single workspace handles Zero Data Retention (ZDR) data that must not persist server-side, yet your application still has to make synchronous inference calls there. The policy denies `aws-external-anthropic:CreateBatchInference` and `aws-external-anthropic:CreateFile` on that workspace's ARN, so new batches and file uploads stop in that one workspace while synchronous inference stays available.

Know its limits before adopting it. Being Deny-only, it grants nothing, so an Allow policy such as `AnthropicInferenceAccess` must accompany it. It also stops creation only; the remaining file and batch actions are not denied until you add them.